An integration engineer, Yuki, notices that the continuation string in her organization list looks like encoded text: `cGFnZV90b2tlbl9leGFtcGxlXzE3MzQ1Njc4OTA=`. She considers decoding it, working out the pattern and building her own strings so that her tool can jump ahead in the list.

She should drop that plan. For the Compliance API's `GET /v1/compliance/organizations` endpoint, the `page` query parameter is an opaque pagination token, meaning a value that the client carries without looking inside. It comes from the `next_page` field of a previous response. Clients should not parse or interpret its contents, because the format may change without notice, and a tool that depends on today's pattern could break. The correct handling is to keep `next_page` as a plain string and send it back as `page` to retrieve the next page of results.